Five tools (web search, web fetch, tool search, structured outputs, and the MCP connector, through which an agent calls an external tool) work on Claude in Microsoft Foundry hosted on Azure. Someone who needs to know how each of them operates in that environment, and how to verify that their own configuration was set up correctly, will find both topics among the stated learning goals of an on-demand webinar on claude.com called "Claude in Microsoft Foundry: Tool Integrations in Practice."